On the checklist for a drone-survey company's map-annotation agent, one item reads "internal TLS: which hostname?" with no answer beside it.

In self-hosted Claude Managed Agents on Kubernetes, the dispatcher, which gives each session a sandbox pod, serves a certificate that the sandboxes trust. It is an EC P-384 certificate, valid for 825 days, covering two cluster names. These commands run once the namespace `cma` exists:

```bash
(umask 077 && openssl req -x509 -newkey ec -pkeyopt ec_paramgen_curve:P-384 -pkeyopt ec_param_enc:named_curve -nodes -days 825 \
  -subj "/CN=cma-dispatcher.cma.svc" \
  -addext "subjectAltName=DNS:cma-dispatcher.cma.svc,DNS:cma-dispatcher.cma.svc.cluster.local" \
  -keyout tls.key -out tls.crt)
kubectl -n cma create secret tls cma-dispatcher-tls --cert=tls.crt --key=tls.key --dry-run=client -o yaml | kubectl apply -f - &&
kubectl -n cma create configmap cma-dispatcher-ca --from-file=ca.crt=tls.crt --dry-run=client -o yaml | kubectl apply -f - && rm -f tls.key
```

The certificate lands in two places: the TLS Secret `cma-dispatcher-tls`, and the ConfigMap `cma-dispatcher-ca` under the name `ca.crt`. The final `rm -f` removes the local private key.